Delta streaming for Claude Managed Agents came to Go in two stages: for events on 2026-06-30 and for threads on 2026-07-22. The first stage was `anthropic-sdk-go` 1.55.0, which also carried agent and deployment webhook events, scoping of vault credential injection, reverse pagination and agent overrides. The second was 1.59.0, which included initial session events and model effort. Between them, on 2026-07-10, the Go SDK's tools started gating session tool calls on `evaluated_permission`, a change made in version 1.57.0.